**Connecting a calendar to the Common Room plugin**

*Q: Once my calendar's MCP server is installed and authenticated, the Common Room plugin should pick it up by itself, right? Or do I have to point the plugin at it?*

Right, it picks the calendar up by itself. For the Common Room plugin, a partner-built plugin in the anthropics/knowledge-work-plugins GitHub repository, your part is to install a compatible calendar MCP server and make sure that it is authenticated. The plugin then automatically detects the server and uses it when it is available. In the plugin's files, the connected calendar is referred to by the placeholder `~~calendar`. Google Calendar (via MCP) is the included server, and Outlook / Microsoft 365 Calendar is another option.